**Estimating task budget spend: which numbers to look at**

A developer sizing a Claude API task budget (beta, header `task-budgets-2026-03-13`, supported on models including `claude-sonnet-5-6` and `claude-opus-5-6`) may be tempted to start from request sizes, since those are easy to log. The budget is an advisory allowance of tokens for a whole agentic loop, and request size predicts it badly in both directions. Anthropic's security-audit illustration, which uses `task_budget: {type: "tokens", total: 100000}` and one `bash` tool, shows why.

*The prompt understates the spend.* The opening request held about 20 input tokens. Claude's thinking and its tool call used 5,000, which left the countdown near 95,000.

*Later payloads overstate it.* The second and third requests carried about 7,800 and about 13,000 input tokens, but they took 6,800 and 7,200 tokens from the budget, leaving roughly 88,200 and then 81,000. Over the loop the client sent about 20,820 input tokens, while the budget was charged 19,000.

*Tool output belongs in the estimate.* Of those 19,000 tokens, 4,000 came from tools: 2,800 of `npm audit` output and 1,200 of grep output. The client supplied them in `tool_result` blocks, and they were deducted because Claude was seeing them for the first time. The other 15,000 were Claude's own thinking, tool calls and report.

A useful estimate therefore sums expected generation and expected tool output across the loop, then leaves generous room. On these models, a budget that is clearly too small can lead Claude to decline the task, scope it down aggressively, or stop early with a partial result.